**Counting entries across three MCP servers**

*I wrap three servers, with 90, 110 and 40 tools, and I also use the built-in toolset. In my head that's four entries in `tools`. Is that how the limit is counted?*

No, your total is 241. When MCP servers are wrapped as custom tools in Claude Managed Agents (beta), every tool that you declare is its own entry in the agent's `tools` array. The built-in toolset, `agent_toolset_20260401`, counts once.

| Item | Entries |
| --- | --- |
| Built-in toolset | 1 |
| First server | 90 |
| Second server | 110 |
| Third server | 40 |
| Total | 241 |

The array is capped at 256 entries, which leaves you 15. Declaring only the tools that the agent is meant to use lowers the count.